**Q: Do my teammates have to install something each time I make a new Claude Code skill? I assumed I'd be sending files around.**

No installation or file passing is needed when you share a repository. Put the skills in the project's `.claude/skills` directory and commit them. Anyone who clones the repo gets those Claude Code skills automatically, with no extra setup step. Updates travel the same way: you push a change to a skill, and each teammate receives it on their next pull. Among the ways to share skills, this is the simplest, because it uses the Git workflow your team already has.